**Handover memo: modernizing the review-summarizing worker**

To the next owner of the Python worker that sends customer reviews to the Claude API through the `anthropic` SDK: three jobs remain, and I suggest taking them in this order.

**Upgrade first.** The worker dates from the time when the SDK was built on `httpx`. Version 1.0 and later are built on `httpx2`. Help for code of that age is available in two forms. One is the v1 migration guide at `https://github.com/anthropics/anthropic-sdk-python/blob/main/MIGRATION.md`. The other is the command `/claude-api upgrade python`.

**Switch the backend second.** The worker is asynchronous and keeps a large number of requests open at the same time. High-concurrency async workloads are the case for the SDK's aiohttp backend, which takes the place of the default `httpx2` one. Install `anthropic[aiohttp]`, then construct the client like this:

```python
from anthropic import AsyncAnthropic, DefaultAioHttpClient

async with AsyncAnthropic(http_client=DefaultAioHttpClient()) as client:
    ...
```

**Review our retry wrapper last.** We wrote a loop that repeats a call after a 429 or a 500 response. The SDK already handles both on its own. Its automatic retries cover these failures:

- connection errors
- status 408
- status 409
- status 429
- any status of 500 or higher

It retries twice by default and uses exponential backoff, meaning that the pause lengthens from one attempt to the next. Compare our loop with that list and decide whether it still adds anything beyond the built-in behavior.